**Q: How does the healthcare plugin's Contract Reasoning skill get from raw contracts to a cited answer?**

Contract Reasoning, part of Anthropic's experimental Claude for Healthcare plugin, reads every contract in extraction passes that run in parallel and use no tools. When those passes cannot finish something, reader agents rescue it. The findings, each with its citation, are filed into a local SQLite database, and the skill composes the chat answer from those stored findings.

According to the skill's README, every claim in the answer carries a quote, and that quote was verified against the document it came from at the time the finding was recorded.